# Decision guide: which control to use when Claude Tag spend runs high

Claude Tag is Claude working in Slack on Team and Enterprise plans. The right control depends on where the spend comes from.

**A channel has high volume and low value.** Set **How Claude participates** to **Only when @-mentioned**, and do this before adjusting the limit. Reading a channel isn't billed. The extra cost of a channel where Claude Tag follows every message comes from the working sessions it starts on its own.

**You don't want members reversing that choice.** Set **Channel member edits** to **Block**. The channel's Configure page, which shows connections and allowed domains read-only, lists routines, and normally lets members add plugins, turns read-only for members in full, the participation choice included. A channel manager you've assigned keeps the ability to change How Claude participates and to edit the instructions and the default model.

**The organization-wide total includes usage that no channel row shows.** One source is one-to-one DMs from workspace members without a connected Claude account, which your organization covers for a limited time. That usage counts toward the organization-wide limit but is absent from the per-channel breakdown. To stop it, turn off **Allow direct messages**, limit **Who can tag Claude** to your organization, or switch Claude Tag off for the workspace.

**You need an enforced stop.** How Claude participates is guidance that Claude Tag follows, whereas the spend limit is enforced. Claude Tag declines work that would cross it and says so in the thread, and the requester can ask an Owner for a higher limit or a larger usage balance. A reply naming a short wait comes from a separate throughput limit, which a higher spend limit won't clear.